# Practice problems: spending decisions on Claude Platform

**1.** A research tool on the Claude API caches a long prompt prefix. Users return to it about every 25 minutes. Which cache lifetime covers that gap?

*Answer:* The 1-hour duration. The default lifetime is 5 minutes. Each use refreshes it for free, but a 25-minute silence outlasts it. The 1-hour option has a higher cache write price than the default.

**2.** Two requests are sent seconds apart, and the second misses the prompt cache. What explains the miss?

*Answer:* Use cache diagnostics. It sets the request against your previous one and reports the place where the prompt prefix changed.

**3.** A request in a cached conversation is refused by a safety classifier. The developer wants the retry on another model handled without a second call. Which feature does that, and which one prevents a double cache write charge?

*Answer:* Server-side fallback has the API retry on a fallback model within the same call and return a single response. Fallback credit bills a retry on another model as if the conversation had been there from the start, so the prompt-cache write is paid once, not twice.

**4.** Responses are more thorough than the task requires. Which setting applies?

*Answer:* Effort, which controls how many tokens Claude spends on a response and lets you give up thoroughness for token efficiency.

**5.** A faster model handles a task well apart from the planning. How can it get help while it generates?

*Answer:* Through the advisor tool. The faster model acts as executor and consults a more capable advisor model mid-generation for a plan or a course correction.